**Where connector restrictions are enforced when Claude works in a sandbox**

Each time a connector is called in Claude's merged chat and Cowork experience on Enterprise plans, the organization's rules for it are applied by Anthropic, and that check takes place outside the cloud sandbox where the task's code runs. Admins can block a connector tool, require approval for it, or restrict it by role. In Organization settings these are the connector policies: Blocked, Needs approval, and per-role restrictions.